In "Zero Trust for AI agents," Anthropic argues that "technical controls only enforce what governance defines." Governance here means the policies that determine when and how an organization uses AI. The guide says that without clear policies, teams make inconsistent decisions on three questions: what agents can do, what data they can access, and who is accountable when something goes wrong.